**After enabling `assume_role`, I kept the Bedrock policy on our Claude apps gateway task role, because I figured token counting still runs as the gateway itself. Right?**

No. Once `assume_role` is set on a Bedrock upstream, Claude apps gateway uses the assumed role's credentials for all of that upstream's Bedrock calls. That covers the free `CountTokens` call the gateway makes for spend metering, too.

So the gateway's own principal (the ECS task role, or the IRSA role on EKS) needs its own Bedrock policy only when some upstream has no `assume_role`. Check your upstreams before removing it: if one of them still lacks the setting, keep the policy. The principal must also retain `sts:AssumeRole` on the role it assumes. `assume_role` requires a gateway running Claude Code v2.1.281 or later.